Amara, a mobile app developer with a sprained wrist, is speaking her prompts this week. Partway through a sentence she fixes a typo by hand, and the microphone turns off with a short message. She wonders whether something broke.

What she saw matches a change in Claude Code 2.1.332 to tap-mode voice dictation. Dictation now stops when the user sends the prompt. It also stops and says why in these cases: the user edits the prompt, a panel covers it, the connection is lost, or a separate recorder program is lost.

Amara's manual fix counted as editing the prompt, so dictation ended and gave the reason. To keep talking without interruption, she finishes speaking before she corrects the text by hand. If dictation stops at another moment with a message, the message tells her why.